**I assumed `setModel()` in the Agent SDK rejects any bad model name with "is not a recognized model id". Behind our gateway it doesn't. Is that a bug?**

That behavior is expected, because the check is narrower than you assumed. For a switch that comes through the Agent SDK or an app on the Anthropic API, Claude Code gives this error only to a string that can't be a model ID, such as a display name or an empty string.

On any other provider, or behind a gateway or a custom `ANTHROPIC_BASE_URL`, only an empty string triggers it. Claude Code can still write its unrecognized-model diagnostic line at request time, and that holds on every provider.